A warehouse-robotics team scripts its Anthropic organization with an Admin API key. Member and workspace calls succeed, yet the step that creates a machine identity for the deployment pipeline is rejected with the very same key.

That step touches a part of the Admin API that is OAuth-only. The endpoints for service accounts, federation issuers and federation rules reject API keys and require an OAuth token with the `org:admin` scope. Requests that create, change or delete a telemetry destination have the same requirement.

For interactive use, the fix is to log in with the `ant` CLI under a dedicated profile:

```bash
ant auth login --profile admin --scope "org:admin" --base-url https://api.anthropic.com
```

The resulting token goes in `ANTHROPIC_AUTH_TOKEN`, which the default SDK client and the CLI read automatically. `ANTHROPIC_API_KEY` must be unset in that shell, because the API key wins when both variables are set.